**Which Claude model IDs let me turn thinking off?**

Ten models support turning off thinking (answering with no reasoning first) on the Messages API:

- Opus: `claude-opus-5`, `claude-opus-4-8`, `claude-opus-4-7`, `claude-opus-4-6` and `claude-opus-4-5-20251101`
- Sonnet: `claude-sonnet-5-5`, `claude-sonnet-5` and `claude-sonnet-4-6`
- Haiku: `claude-haiku-5-5` and `claude-haiku-4-5-20251001`

Claude Sonnet 5.6 is absent because it always thinks. The value for `thinking.type` depends on the model: Claude Sonnet 5.5 takes `"between_tools"`, while Claude Haiku 5.5 and Claude Opus 5 take `"disabled"`, all three at `high` effort or lower. To confirm the value for any model, read `capabilities.thinking.types` from the Models API.